**Exercise: read four log lines from a cached Claude conversation**

A chat service calls `claude-opus-5-6` through the Claude Messages API with prompt caching and cache diagnostics, the feature that compares a request with an earlier one named in `diagnostics.previous_message_id`. The service logs three values per turn (token counts are illustrative):

| Turn | `previous_message_id` sent | `diagnostics` returned | `cache_read_input_tokens` |
| --- | --- | --- | --- |
| 1 | `null` | `null` | 0 |
| 2 | id of turn 1 | `null` | 41850 |
| 3 | id of turn 2 | type `messages_changed` | 41850 |
| 4 | id of turn 3 | type `system_changed` | 0 |

Each row holds two separate answers. The `diagnostics` column says whether the request changed, and `usage.cache_read_input_tokens` says whether the cache was hit. The pairing shows where to look.

**Turn 1.** Zero reads here need no troubleshooting. With `previous_message_id: null`, `diagnostics` is always `null`, and reads are normally zero because this turn writes the cache instead of reading it.

**Turn 2.** A real id was passed, no divergence was reported and reads are high, so the cache hit.

**Turn 3.** This combination is rare. Something changed late in the prompt, yet an earlier `cache_control` breakpoint still matched. Fix it, but expect the impact to be low.

**Turn 4.** A `*_changed` type next to low or zero reads means the request itself changed, and `type` names the cause. For `system_changed`, the usual culprit is a timestamp or request ID interpolated into the system prompt. Make the system prompt a byte-stable constant and move the changing value into the `user` message about to be sent. The same reasoning covers `model_changed`, `tools_changed` and `messages_changed`.